The Titan Email plugin in the Claude marketplace connects Claude to a Titan business email account, and its task tools include `createTask`, `completeTask`, `getTaskList` and `getCompletedTasks`. The plugin's listing says that Claude can manage the user's to-do list, which covers reading tasks as well as creating and completing them. Availability depends on the user's Titan plan, which varies by provider.